**`failed` results for tool errors in an async loop**

A `failed` result is a `tool_result` that tells Claude a call has ended. In an async tool loop on the Claude Messages API, use it when a quick tool fails or when a slow tool can't start: answer the call with a `failed` result, and don't let the error end the loop. The reference Python loop does this. The programs in the tutorial "Build an async tool loop" leave the step to you for your own tools, so add it when you start from one.